**What `text_editor_20250728` changes**

*We run Claude's text editor tool as `text_editor_20250429`. What do we gain from the July version? Large files are our pain point.*

Released July 28, 2025, `text_editor_20250728` fixes some issues and adds an optional `max_characters` parameter, which controls truncation when Claude views large files. In every other respect it is identical to `text_editor_20250429`. The parameter works only with `text_editor_20250728` and later versions. With the Python SDK:

```python
client = anthropic.Anthropic()

response = client.messages.create(
    model="claude-opus-5-6",
    max_tokens=1024,
    tools=[
        {
            "type": "text_editor_20250728",
            "name": "str_replace_based_edit_tool",
            "max_characters": 10000,
        }
    ],
    messages=[
        {
            "role": "user",
            "content": "There's a syntax error in my primes.py file. Can you help me fix it?",
        }
    ],
)
```